An app that lets users choose among several Claude models may want to offer a "run code" option only where it will work. Each model can be checked in advance through the Models API. The value that reports acceptance of the code execution tool sits under the server tools branch of the model's capabilities: `capabilities.server_tools.code_execution.supported`. The top-level `capabilities.code_execution` value is the wrong one for this purpose, because it concerns tool calls made from inside the sandbox.